**Group installation settings replace, they do not add**

A group installation setting in the Claude Enterprise Plugins API takes the place of the organization-wide value for that group's members. If the group holds `available` and the organization later moves to `required`, those members stay on `available`. Closing a pilot therefore takes two steps in order: set the organization-wide value first, then delete the group's setting.

```http
DELETE /v1/organizations/plugins/{plugin_id}/installation_settings/{target}
```

Here `{target}` is the group's ID, and once the setting is gone the group follows the organization again.